An infrastructure engineer asked Claude to report when his deployment-script session wrapped up. The script finished hours ago, yet no notice came, and he had earlier set that session to reject incoming messages.

That setting explains the silence. Claude Code's inbound controls, which decide whether a session delivers, holds or refuses what other sessions send, apply to idle notices just as they apply to messages. An idle notice is the one-time signal that a session on the same machine went idle or exited (v2.1.236 or later in both sessions). With `refuse` set on either side, nothing arrives. A watched session on `refuse` drops the request and neither records nor answers it, so the subscription runs out unanswered after 12 hours. An asking session on `refuse` never subscribes in the first place.